Ravi is building an agent for his clinic-software startup's sales desk. After each demo call it should file a feature request, notify his own server, book a follow-up and log a note on the customer. All four are stand-ins for now, and he wants to know the minimum each needs.

The template mock schemas in Anthropic's launch-your-agent skill, a Claude Code skill for Claude Managed Agents, list the required fields:

- `issue.create` requires `title` and `description_markdown`. Its optional `priority` is `urgent`, `high`, `medium` or `low`.
- `webhook.post` requires `url` and `json_body`. Its `method` is `POST`, `PUT` or `PATCH`, with `POST` as the default.
- `calendar.create_event` requires `title`, `start_iso` and `end_iso`, with the start described as ISO 8601 with timezone.
- `crm.create_note` requires `entity` (a company or contact name, or CRM ID) and `note_markdown`.

The templates are trimmed and meant to be extended to match Ravi's real systems.